**What the Process Street integration covers**

The Process Street integration for Claude lets users ask questions about five kinds of things in Process Street: workflows, runs, tasks, users and data sets. Its Claude marketplace listing adds that users can also take action on those items safely. The safety claim is the listing's own, whose opening sentence reads: "Ask questions about your workflows, runs, tasks, users, and data sets, and take action on them safely."